**Q: Good agent use case, but not ready to build. What then?**

In the agent playbook of Anthropic's forward deployed engineering (FDE) team, each proposed use case faces two prioritization checkpoints: whether it is agent-shaped, and whether it is ready to build. A use case that clears the first but fails the second is routed to Delay, one of four routes out alongside Build, Redirect and Backlog. It goes there with a short list of what needs to change. Only a use case that passes both checkpoints is given a dedicated team, and it then moves on to Phase 2: Discover and design.